Planning to have ZDR (zero data retention) or Enterprise Frontier Safeguards on an AWS account affects the very first step of linking it to an Anthropic organization for user profiles. The platform shouldn't begin in the Verification Portal, and since it can't unlink an account itself, the decision belongs before any link is begun. It asks its Anthropic account team for the procedure and, in every such case, starts the link from AWS.